**Briefing: how the inbox-manager skill keeps "Needs you" short and correct**

In Anthropic's knowledge-work-plugins GitHub repository, the Small Business plugin's inbox-manager skill has a triage rules reference that divides an owner's email among "Needs you," "Drafted" and "Handled." The reference places the skill's entire value in the first of these, the bucket of items requiring the owner's own action, being short and correct. Four rules bear on that goal.

**Length.** The target is five items where possible, and it is not a cap. When eight emails qualify, all eight are listed. When twenty qualify, the rules conclude that the threshold is wrong and that the triage needs tightening, not that the owner needs a longer list.

**Order.** Claude is told to rank the items by consequence and not by when they arrived. The test is what happens if an item is missed for 24 hours, so a license that lapses on Friday is placed above a newer vendor question sent an hour ago.

**What stays out.** Cold sales pitches are filed as "Handled," the bucket reported only as a count. They get no drafted reply and are not surfaced. The stated reason is that owners receive dozens of them and each one surfaced costs credibility.

**What goes in despite doubt.** An email that cannot be classified is placed in "Needs you," and Claude is told to say plainly that it was unsure. The rules justify this with the line "Under-filing is cheap; over-filing loses a customer."